A request that downloads Message Batch results from the Claude API can include up to three optional Anthropic headers. Two of them carry a string: one is `anthropic-version`, and the other is `anthropic-workspace-id`. The third carries an array of `AnthropicBeta` values and is named `anthropic-beta`. This set of headers applies to `GET /v1/messages/batches/{message_batch_id}/results`, the beta endpoint known as Retrieve Message Batch results.